**Exercise: name the evaluation gate that each Agent Skill failed**

Enterprises deploying Agent Skills on Claude Platform should check five dimensions before approval: triggering accuracy, isolation behavior, coexistence, instruction following, and output quality. A Skill is a directory of instructions and resources for Claude. Match each report below to one dimension, then compare with the answers.

**Reports**

A. The finished report has formatting errors, and some data is missing.
B. A user mentions a spreadsheet while discussing the data in it, and the Skill activates anyway.
C. After this Skill was installed, older Skills stopped activating on queries they used to handle.
D. `SKILL.md` points to a file that is not in the Skill's directory.
E. The Skill lists validation steps and a library to use, but the transcript shows the steps skipped and a different library used.

**Answers**

A is *output quality*, which asks whether the results are correct and useful.

B is *triggering accuracy*. The Skill should activate for the right queries and remain inactive for unrelated ones, and a passing mention of a spreadsheet is not a reason to run.

C is *coexistence*, the check on whether a new Skill harms the others. An overly broad description that steals triggers is the typical cause.

D is *isolation behavior*, which tests whether the Skill works correctly on its own.

E is *instruction following*, a measure of how accurately Claude carries out what the Skill says.

Reports A and E are easy to confuse. E concerns the process Claude followed, while A concerns the result the Skill produced.